Who can ask for another model when an agent's turn is declined? On self-hosted Claude Managed Agents, the server that you run can make that request on your behalf. The situation arises because a safety classifier's refusal stops the turn, and sending the same request to the same model usually brings another refusal. A fallback model is a different model that can take the refused request. For self-hosted deployments, this server-made request is covered under the name Model fallback.